**Q: What does a Claude Code agent hook return to block something, and does a block end the turn?**

An agent hook (`type: "agent"`, an experimental hook that spawns a subagent to verify a condition) blocks with:

```json
{ "ok": false, "reason": "..." }
```

Otherwise it returns `{ "ok": true }`.

On `ok: false`, Claude Code treats the agent hook the way it treats a prompt hook with `continueOnBlock: true` on the same event. That setting, on the events it applies to, feeds the reason back to Claude and continues instead of ending the turn. On `PreToolUse`, for example, the tool call is denied and Claude receives the reason as the tool error so it can adjust. On `PostToolUse`, the reason goes back to Claude and the turn continues.